**Is Tasklet's Instant Apps feature basically a static report generator?**

No. Instant Apps lets Tasklet agents generate live, interactive web applications on the fly, connected to the user's real data. Anthropic's case study gives the example of a marketing dashboard built in minutes and wired directly to the user's real accounts. The feature relies on Claude's code generation to produce functional UI rather than static output, which CEO Andrew Lee said wasn't possible with earlier models. Lee saw Instant Apps and computer use (Claude navigating a web interface in a cloud browser) as the areas where Claude's latest models were pulling furthest ahead. Tasklet was then using Claude Sonnet 4.6 and Claude Opus 4.6.